Marta maintains scripts for a small game studio, all of them written in Lua. She works in Claude Code and wants Claude to get help from a tool built for the language when it reads her files. She asks a colleague whether anything like that exists.

The colleague points her to Lua LSP, a plugin listed in the Claude marketplace at claude.com/marketplace/plugins/lua-lsp. Its listing describes it as "Lua language server for code intelligence." A language server is a program that analyzes code in one language and supplies features such as completion and diagnostics. Lua LSP integrates the Lua Language Server with Claude Code, and its stated purpose is intelligent code assistance for Lua development. Marta can find the plugin on that marketplace page and install it for use with Claude Code.